**Hi all, our pilot users are stuck at the Microsoft login for Claude's M365 connector with AADSTS65001. Is there anything they can do, or is this on me as admin?**

That one is yours. In setup of the remote Microsoft 365 connector for Claude Desktop on 3P, `AADSTS65001` (admin consent required) means a required admin consent step was skipped or left incomplete, and completing it is the fix. A likely gap is consenting Anthropic's connector app into your tenant through this URL, with your Directory (tenant) ID substituted:

```text
https://login.microsoftonline.com/YOUR_TENANT_ID/adminconsent?client_id=07c030f6-5743-41b7-ba00-0a6e85f37c17
```

Setup requires a Global Administrator or Cloud Application Administrator. Accepting approves every requested permission for all users, write scopes included, so revoke the write scopes afterward if the connector should stay read-only or limited to specific users.